**Attach refused over the transcripts bucket**

Question: One attach call, two fields, a failed check on `transcripts_storage`. What state am I in, and what next?

Answer: Nothing changed. When the Admin API's External Storage attach request (customer-owned storage, Enterprise Frontier Safeguards beta) fails a check on `transcripts_storage`, it returns a 400 error, and a `safeguards_storage` in the same request isn't attached either. Next, read `check` in `error.details.failed_checks`. If the code is `storage_verification_failed` with one `transcripts_support` object, resending doesn't help on Amazon S3, and the `message` says why. On Google Cloud Storage, do what the `message` says and resend. For `already_registered`, contact your Anthropic account team. For any other check, fix what its `message` says, then send the request again.